One customer's requests can bring a safety enforcement action on a developer's whole organization when that developer serves many customers through the Claude API without separating them. Anthropic's automated safety classifiers review API traffic, and the customers' requests share one organization, distinguished at best by the free-text `metadata.user_id` value. This exposure comes from operating without user profiles, the Claude Platform feature that attributes requests to individual end customers.